A-to-Z-only lowercasing is the first rule of the in-code email comparison in Sign in with Claude (beta). A built-in case function is avoided because it might also change other letters. The second rule is that the whole addresses must be identical, with dots and anything after a `+` kept. This Python helper compares a stored address with the ID token's `email` claim:

```python
def lower_a_to_z(address: str) -> str:
    return "".join(
        chr(ord(c) + 32) if "A" <= c <= "Z" else c for c in address
    )


def same_address(stored: str, claim: str) -> bool:
    return lower_a_to_z(stored) == lower_a_to_z(claim)
```